Three tasks remain on Mei's list after her first reserve review with Claude: check her link ratios against industry data, test how much the tail assumption matters, and write up the method changes. She isn't sure where to ask each one.

Claude Academy's reserve review workflow sends each follow-up to a different tool. The benchmark question goes back to the original review conversation in Claude Cowork, where she asks whether her 12-24 and 24-36 link ratios match NAIC's published industry benchmarks. The sensitivity belongs in Claude for Excel, once the workbook is clean:

```
rebuild the tail sensitivity — show ultimate at tail factors of 1.010, 1.015, 1.020, 1.025, hold everything else constant
```

The methodology change disclosure is drafted in Claude for Word, and only once the reserves are locked.